# Practice problems: Claude Managed Agents endpoint limits

These exercises cover the per-organization request limits of Claude Managed Agents (beta). Try each one before reading its answer.

**Problem 1.** In one minute, an organization sends 40 requests that create agents, 230 that create sessions, and 50 that create environments. No single resource type reaches 300. Is the traffic within the limit?

*Answer.* No. Agents, sessions, and environments are all created through create endpoints, which are limited to 300 requests per minute for the organization. The total is 320.

**Problem 2.** A dashboard sends 500 retrieve requests, 400 list requests, and 100 stream requests per minute. A colleague worries that this is far above 300. Which limit applies?

*Answer.* The read limit applies. Retrieve, list, and stream operations are read endpoints, capped at 1,200 requests per minute per organization. The dashboard's 1,000 requests fit, provided the rest of the organization sends no more than 200 reads in the same minute.

**Problem 3.** A job makes six read requests for every session it creates, all within the same minute, and it is the organization's only traffic. Which limit does it reach first?

*Answer.* The read limit. Reads are allowed at four times the rate of creates (1,200 against 300), and this job's ratio is six to one. At 200 sessions per minute it makes 1,200 reads while using only two thirds of the create limit.

**Problem 4.** An organization peaks at 100 creates and 600 reads per minute. Can it conclude that nothing else restricts its Managed Agents usage?

*Answer.* It cannot. Organization-level spend limits and usage-tier rate limits also apply, in addition to the two endpoint limits.